An operations script for a logistics company already talks to Claude through the Anthropic Rust SDK (beta). It now has to reach a Claude API endpoint for which the SDK offers no method, and the engineer is about to add a second HTTP library for that one call.

The existing client can make the call. It has `get()`, `post()` and other HTTP methods, meant for endpoints that the SDK has no method for. Pass the path, attach a body with `json_body()`, and await the result:

```rust
let body = json!({ "name": "my-widget" });
let widget: Value = client.post("/v1/widgets").json_body(&body).await?;
```

The path `/v1/widgets` and the body are illustrations to be swapped for the real endpoint and payload. The `json!` macro builds the request body, and the response lands in `widget` as a JSON `Value`.